# Questions and answers on Zapier for Home Services

**What is it?**
Zapier for Home Services is a plugin with a listing in the Claude marketplace. It is meant for running the office side of a home service business with Jobber, Housecall Pro and ServiceTitan.

**Which office tasks does it take on?**
The listing names texting appointment reminders, getting more Google reviews, answering new leads and chasing open estimates.

**What comes with it?**
There are six named components: `home-services-setup`, `new-lead-intake`, `estimate-follow-up`, `appointment-reminders`, `job-lookup` and `google-reviews`. The plugin also includes `SessionStart`, an item that runs when a session starts.

**Which component gets a business connected?**
That is the role of `home-services-setup`. It sets up Zapier for a plumbing, HVAC, roofing, electrical, cleaning or landscaping business, and it does so by connecting one of Jobber, Housecall Pro, ServiceTitan or JobNimbus together with one lead source, meaning a service that supplies new customer inquiries.

**How does the plugin go about getting more Google reviews?**
The `google-reviews` component sends the customer a review link through Zapier. The trigger is a job being marked complete in Jobber, Housecall Pro or ServiceTitan.

**Do setup and reviews name the same products?**
They share Jobber, Housecall Pro and ServiceTitan. JobNimbus is a fourth option for `home-services-setup`, while the review link sent by `google-reviews` is described for jobs completed in the three shared products.